**Visible reasoning text that doesn't match the token count**

Someone comparing the readable text of a Claude API response with its bill will find that the two don't match:

```json
{
  "usage": {
    "input_tokens": 64,
    "output_tokens": 505,
    "output_tokens_details": {
      "thinking_tokens": 163
    }
  }
}
```

Here 163 of the 505 billed output tokens went to the full thinking, the reasoning that Claude did before answering. That reasoning reaches the application through the response's thinking blocks, which have two features to know by name: summaries and signatures. Producing a summary adds nothing to the bill.